**Worked example: one department, two sub-agencies, in Claude for Government**

Suppose that a department with two sub-agencies, A and B, adopts Claude for Government. The department is hypothetical. The features are the ones that Anthropic described on July 7, 2026, at the public beta launch of Claude Code and Claude Cowork in Claude for Government Desktop.

The department-level administrator begins by dividing resources. She allocates some seats and some prepaid usage to A and some to B. She can allow each sub-agency to manage its own users, so A handles A's staff and B handles B's.

Next come the defaults. Layered configuration sets them for the sub-agencies, and they include the things that Claude can connect to, the features that are available, and instructions guiding how Claude interacts with users.

Limits are then attached to seat tiers. Using group mappings from SCIM (System for Cross-domain Identity Management, a standard for provisioning users and groups), administrators can give a specific tier its rate limits, its dollar caps and its allowed models. Two tiers could therefore be set up with different caps and different lists of models.

Later, an organization administrator wants to check what was changed. Claude for Government records every administrative action in a tamper-evident, hash-chained audit log, and organization administrators can review that log directly in the product. A separate control covers the vendor: sensitive operations on Anthropic's side need the approval of two people.